To close a month other than the previous calendar month in Anthropic's small-business plugin, the owner passes `--month` with a value in `YYYY-MM` format. To save somewhere other than Drive / OneDrive alone, which is the default `files` setting, the owner passes `--save-to` with `desktop` or `both`. These are the two arguments parsed by the plugin's month-end skill, close-month.